A `max_tokens` value copied from Claude Haiku 4.5 code deserves a second look on Claude Haiku 5.5, for two separate reasons. The tokenizer turns equivalent output into more tokens, so the same answer might be cut off. Thinking also counts toward the limit, and a request with a small limit can end with `stop_reason: "max_tokens"` before any text appears. The remedies are a higher limit that leaves room for thinking, or a lower effort level through `output_config.effort`.